Condition first, quoted reply second: this is the pattern for each scenario guideline in Anthropic's enterprise chatbot example of keeping Claude in character. The conditions all start with "If", namely "If asked about AcmeTechCo IP", "If questioned on best practices" and "If unclear on a doc", and each is followed by sample words for the persona to use. The three guidelines are introduced by a sentence that restates the character's name: "As AcmeBot, you should handle situations along these guidelines:".